Lena is writing error handling for her team's Model Context Protocol (MCP) server. She has been returning a number she made up whenever a request's headers disagree with its JSON body, and client developers keep asking what it means.

A defined code exists in SEP-2243, the MCP proposal created 2026-02-04 that mirrors request fields into HTTP headers on the Streamable HTTP transport. When a server rejects a request because header validation failed, it MUST return a JSON-RPC error response with code `-32001`, named `HeaderMismatch`. The code covers headers that do not match the corresponding body values as well as required headers that are missing or malformed. It sits inside JSON-RPC's implementation-defined server error range, `-32000` to `-32099`.

Lena swaps her invented number for `-32001`. Because SEP-2243 is a Final, historical record that omits later protocol changes, she also checks the current specification, which is authoritative.